A developer reading diff results for a Claude API harness might skim past a line that begins with `!`, taking it for advice. That would be a mistake. On models with preserved thinking, where replayed reasoning must match its conversation (Claude Mythos 5.2, for example), the API rejects resent turns whose `thinking` blocks were reordered or lost a member from the middle. The Python script `prefix_diff.py` flags this case as a break and includes it in its exit status. Look for the label `CHAIN-BREAK`.